**One click member, two ways to say where**

A button can be identified as a known element or as a spot in the viewport, and a handler for Claude's browser use tool (`browser_toolset_20260801`) has to accept both. The element form looks like `{ "type": "ref", "ref": "ref_4" }`, using a reference returned earlier by `read_page` or `find`. The positional form supplies `x` and `y`. In Python the branch is short:

```python
target = tool_input["target"]
if target["type"] == "ref":
    where = target["ref"]
else:
    where = (target["x"], target["y"])
```

Both forms arrive in the `target` parameter of `left_click`.